An install of Claude Desktop on Windows can last several minutes when the firewall silently drops the connections for the certificate revocation check, so a rule that blocks them should reject them at once. With the block in place, Claude Desktop on third-party (3P) still installs and runs, only without the revocation check, and the shell commands of tasks may be slower to start. The hosts involved belong to DigiCert: `crl3.digicert.com`, `crl4.digicert.com`, and `ocsp.digicert.com`.